**Added `context_management` to my Messages API request for `claude-opus-5-6`. Is that everything I need for old tool results to get cleared?**

One piece is missing: the request must also carry the beta header `context-management-2025-06-27`. Context editing, the Claude Platform feature that clears selected content from conversation history before the prompt reaches Claude, is in beta on every model, `claude-opus-5-6` included. Changing to another model doesn't remove the requirement.

A single header value covers both server-side strategies: `clear_tool_uses_20250919` for tool result clearing and `clear_thinking_20251015` for thinking block clearing. You configure each strategy independently, and the requests go to `/v1/messages` with `context-management-2025-06-27` attached.